**Flagging an outdated article to Claude**

Help center articles age, and an app answering from one may want users told that the details could be wrong. In the Claude API's citations feature, that caution can travel with the document without becoming quotable text, by going in the document block's `context` field. The PetWorld loyalty program example in the Claude Cookbook takes this approach for an article last updated 12 months earlier, asking that the user be informed after the guidance is given.

```python
document = {
    "type": "document",
    "source": {"type": "text", "media_type": "text/plain", "data": "<loyalty program article>"},
    "title": "Loyalty Program Details",
    "context": "WARNING: This article has not been updated in 12 months. Content may be out of date. Be sure to inform the user this content may be incorrect after providing guidance.",
    "citations": {"enabled": True},
}
```